**`details.content` is not an exact copy**

`details.content`, the stored request and response in a flagged message read from the Safety Cases API (beta, part of the Compliance API), differs from the original exchange. Anthropic makes four kinds of changes:

* Some URLs are cut to their host.
* MCP server tokens are redacted.
* Thinking blocks are removed.
* An image or a document can be replaced with resized images or a placeholder.